**Android-MCP apparently needs something called UV. That's a Python package manager I install separately, correct? What's the command?**

Correct. UV is a fast Python package manager, in the words of the Android-MCP listing in the Claude marketplace, and this MCP server for Android devices requires it. The listing gives this installation command:

```
curl -LsSf https://astral.sh/uv/install.sh | sh
```

For detailed installation instructions, the listing refers readers to the UV documentation at https://github.com/astral-sh/uv. UV is one of three minimum requirements for Android-MCP. The other two are Python 3.13 or higher and Android Debug Bridge (ADB), which must be installed, with the device connected and authorized.